**Our dashboard shows the share of Claude API requests with invalidated thinking on Sonnet 5.5, and it looks terrible. Is that the right number to track while we fix things?**

It overstates the damage. Sonnet 5.5 has preserved thinking, the check that each `thinking` block still matches the conversation that produced it. After one edit to an earlier turn, the same stale block fails again on every later request that replays it, so one break gets counted many times. Measure per conversation instead, asking two questions of each: did this conversation break, and at which turn? The unit is conversations that keep their reasoning, rather than requests that pass, and that per-conversation count is the number that shows whether a fix worked.